A brewery-tour booking assistant had uploads and bulk jobs blocked in its production workspace last week, so the developer is surprised that a cleanup script can still cancel an old bulk job and page through the list of earlier ones. On Claude Platform on AWS this is expected. Denying `aws-external-anthropic:CreateFile` and `aws-external-anthropic:CreateBatchInference` in AWS IAM blocks creation and nothing more. The actions that get, list or delete files are not denied, nor are those that get, list, cancel or delete batches, so they keep working wherever an Allow policy grants them. `AnthropicInferenceAccess`, for example, includes `Get*`, `List*`, `CancelBatchInference` and `DeleteBatchInference`. A complete lockdown requires naming each remaining action in the Deny: `GetFile`, `ListFiles`, `DeleteFile`, `GetBatchInference`, `ListBatchInferences`, `CancelBatchInference` and `DeleteBatchInference`.